`jwt_exp`, assigned to `inference.credentials.exchange.expiry` (`CMA_INFERENCE__CREDENTIALS__EXCHANGE__EXPIRY`), makes a self-hosted Claude Managed Agents server read a model gateway token's lifetime from the token's `exp` claim and nothing else. The other value, `expires_in`, is the default. Despite its name, it considers both the `expires_in` field of the OAuth response and the `exp` claim, and takes the earlier one. The setting applies only with the `oauth_exchange` credential supplier.